A backend developer whose company runs Claude Code through Amazon Bedrock picks a newer Opus model, and a moment later finds the session back on the old one, with this on screen:

```text
Switched back to Opus 4.8 because Opus 5.5 is not available to you on Amazon Bedrock
API error: 403 ...
```

A `Switched back to` message means Claude Code sent a test request for the model she picked, and her cloud provider or LLM gateway refused it. The fix lies in the error at the end of the message, here a 403. Once she resolves that error, she can pick the model again or run `/model` with her provider's ID for it. For questions of access and permissions, Claude Code has setup guides for Amazon Bedrock, Google Cloud's Agent Platform and Microsoft Foundry.